**Slightly nervous question before launch day: if our committed priority capacity runs dry mid-spike, do Claude API calls sent with `service_tier="auto"` just fail?**

Running out of Priority Tier capacity doesn't make them fail on that account alone. Under `"auto"`, the default value of `service_tier` on the Messages API, a request takes Priority Tier capacity when some is available. When none is, it falls back to your organization's other capacity. A request that isn't assigned Priority Tier proceeds at standard tier, which has best-effort availability.

All of this assumes that your organization already holds a capacity commitment. Priority Tier is available only to such organizations, so `"auto"` doesn't unlock it for anyone else. Service tiers are legacy, and new commitments can't be purchased.